Adding one range to an IP allowlist with the Claude Admin API (beta) takes two steps: read the list, then send back the complete set of ranges with the version from that read. Neither field may be omitted. In the Python SDK:

```python
client = anthropic.Anthropic()

current = client.beta.organization.ip_allowlist.retrieve()

allowlist = client.beta.organization.ip_allowlist.update(
    ip_ranges=[*current.ip_ranges, "2001:db8::/48"],
    ip_ranges_version=current.ip_ranges_version,
)
```

The `update` method sends `POST /v1/organizations/ip_allowlist`.